A sales operations analyst wants to update part of a plugin that Cowork lists under "Skills". Looking at the plugin's folders, he finds that the item lives in a directory called `commands/`, not under `skills/`, and he doubts it can be customized the same way.

It can. According to cowork-plugin-customizer, a skill in Anthropic's knowledge-work-plugins repository, some plugins include a legacy `commands/` directory, and the Cowork UI now presents its contents alongside skills as a single "Skills" concept. Because users see one category, the skill tells Claude to handle both file patterns alike when customizing:

```
commands/*.md
skills/*/SKILL.md
```

The analyst can ask for the change using the item's name as Cowork shows it. Whether it is stored as a Markdown file in `commands/` or as a `SKILL.md` file in a skill folder, Claude is instructed to treat it the same way.